**`remaining` is not a per-request counter**

`remaining` is the optional field of `task_budget` (Claude Messages API beta, header `task-budgets-2026-03-13`) that carries leftover budget from a prior request and defaults to `total`. Lowering it in client code on each follow-up invalidates any prompt cache prefix that contains it. To keep caching intact, set the budget once at the initial request, leave it unchanged, and let the server-side countdown guide Claude. The field's use is after client-side compaction, updated only when history is replaced. A loop resending full history omits it, as in this Python value:

```python
"task_budget": {"type": "tokens", "total": 128000}
```